**The side effect of splitting a rejected tag request**

Breaking a failed request into single-tag requests shows which tag the Claude Admin API rejects, but it isn't a dry run. Tags that pass are applied to the project, which may leave it with a partial set. Splitting is still the way to locate the culprit in the project tags beta, because the `400` and `403` errors that carry an `error_code` don't name the tag responsible.